Tomasz maintains an open-source library and wants to try a new commit-writing skill for one afternoon. His plan is to edit his settings file to turn off Claude's default git guidance, run the experiment, and remember to change the file back afterward.

Claude Code has a per-session override that saves both edits: `CLAUDE_CODE_DISABLE_GIT_INSTRUCTIONS`. It pairs with the `includeGitInstructions` setting, the Boolean (default `true`) that decides whether Claude receives the built-in commit and pull request instructions and the git status snapshot read at the start of a conversation. For one session, `CLAUDE_CODE_DISABLE_GIT_INSTRUCTIONS` takes precedence over whatever that key says.

Tomasz can leave `includeGitInstructions` untouched in his settings and use the override for the trial session. If the skill works out, the lasting change belongs in a settings file:

```json
{
  "includeGitInstructions": false
}
```